**Q: Roam Research connector for Claude: what can it look at, and can it do real queries or only keyword search?**

It handles both. On the reading side, the Roam Research connector lets Claude read and search your pages, blocks, daily notes, comments and backlinks. Beyond plain search, Claude can run structured queries across your graph, and it can also run queries written in Datalog, a query language. The connector's tool list includes `search` and `roam_query`, along with `datalog_query`. All of this applies to the Roam graphs that you have chosen to connect to Claude.